**Q: Where do I get the keys to verify Claude Tag identity tokens? Do I need credentials to download them?**

No credentials are needed. For the identity tokens that Claude Tag sends through Federated agent access, two public documents can be fetched without authentication:

```text
https://identity.anthropic.com/agents/.well-known/openid-configuration
https://identity.anthropic.com/agents/jwks.json
```

The first is the OpenID Connect (OIDC) discovery document. The second holds the signing keys as a JSON Web Key Set (JWKS), and it is the `jwks_uri` that the discovery document names. The keys rotate, so don't copy a single key out of the JWKS and pin it. Select the key by the token's `kid` header and refetch the set when an unknown `kid` appears.